**Q: Claude Tag says "That address is already connected as a gateway" while I'm adding an authorization server. We retired that gateway and want the address for the server now. How do I free it?**

That message in the **Connect an authorization server** dialog means your token endpoint or **Issuer URL** value matches a gateway connected in one of your organization's bundles. One address can't be both, since a token sent to the gateway could be replayed to the server as a grant.

Free it in this order:

1. Delete the gateway's connection from its bundle.
2. In the **Gateways** table under **Federated agent access**, click **Remove** in the gateway's row.

If the gateway should stay, enter the token endpoint and issuer identifier your authorization server publishes instead.